The message queue in Claude Code holds text that you type and submit with `Enter` while Claude is working, so the current turn isn't interrupted. Delivery depends on timing. If Claude is running tool calls when you queue a message, Claude Code hands the message over as soon as those calls finish, and Claude reads it within the same turn. Any messages still waiting when the turn ends are sent automatically, with no further key press, in the order you typed them. Commands and `!` shell commands follow a different rule and wait for the turn to end.